**Font color versus fill color in the dcf-model skill**

Excel valuation models built with the dcf-model skill, part of Anthropic's anthropics/financial-services repository, carry two layers of color. The skill summarizes the split this way: font color tells you what a cell is (input, formula or link), and fill color tells you where you are (header, data or output).

The layers differ in origin and in force. Font colors are mandatory and come from the `xlsx` skill, which dcf-model uses for all spreadsheet operations and which also provides formula construction rules, number formatting conventions, `recalc.py` recalculation, and error checking and validation. Fill colors are a default, and a user's template or explicit color preference always overrides them.

| Font color | RGB | Used for |
|---|---|---|
| Blue | 0,0,255 | All hardcoded inputs, such as stock price, shares, historical data and assumptions |
| Black | 0,0,0 | All formulas and calculations |
| Green | 0,128,0 | Links to other sheets |

| Fill | Hex | Used for | Text |
|---|---|---|---|
| Dark blue | `#1F4E79` | Section headers | White bold |
| Light blue | `#D9E1F2` | Sub-headers and column headers | Black bold |
| Light grey (or plain white) | `#F2F2F2` | Input cells | Blue |
| White | | Calculated cells | Black |
| Medium blue | `#BDD7EE` | Output rows such as per-share value and enterprise value (EV) | Black bold |

The default palette totals three blues, one grey and white. Green appears only as a font color, because the skill says not to introduce greens, yellows, oranges or multiple accent colors as fills. Beyond color, every file must satisfy the `xlsx` skill's requirements, including zero formula errors and proper recalculation.